**I figured moving a local session into a project brings my code along. So the new thread will have my files?**

It won't have the code. When you move a local session into a Claude Code project with **Move to project** in the desktop app, tool output stays behind, and so do the code and text files in the session's folder. The thread does get your messages and Claude's replies.

To bring the code, push the branch and add its repository to the project before you move the session. After the move, tell Claude the branch name. The app archives the original, so if the session has a worktree, take care of keeping its uncommitted changes first. Projects are in public beta.